**How do I say "nothing happened with tabs" after an ordinary click? An empty placeholder?**

Absence is the signal. For the browser use tool (`browser_toolset_20260801`) on the Claude API, there are two levels of omission. If you have no tab state to report, drop the `browser_state` block from the result. If you do send the block but the call had no side effects, such as opened tabs or download events, drop the `state_changes` field; the API rejects an empty array there.

Placement is restricted as well. The block may appear only in a `tool_result` that answers a browser member call, at most one time in that result, and never in a result flagged `is_error: true`. Successful `new_tab`, `switch_tab`, `close_tab`, and `list_tabs` results are different: each consists of exactly one such block.